Data that a server produces after running a tool and text that a language model generates under a schema constraint are two separate things. The second is known as LLM "structured outputs". The first, in version 2026-07-28 of the Model Context Protocol (MCP), is returned as a JSON value in a tool result's `structuredContent` field and has no relation to that model feature.